**What a launcher's `sandbox-exec` profile grants to Claude's commands**

A `sandbox-exec` profile used by a corporate launcher on macOS doesn't separate Claude Code from the commands that Claude runs in a Claude Desktop on 3P Code session: both get identical access. As a result, commands can read the certificate files passed to Claude Code, can modify the user's Claude Code settings in `~/.claude` and `~/.claude.json`, and can change files that other programs keep in the user's temporary folder. Plan the profile with that in mind, and use a client certificate for that device or user alone.